The code `unsupported_content_type` tells you that the Claude API's web fetch tool reached content in a format it cannot handle. Text, HTML and PDF are the supported formats. That list is not fixed, however, and it can grow without notice. A format that triggers this error today may be fetched successfully later, so the error should not serve as your mechanism for keeping other content types out.